**How `anthropic/requiresUserInteraction` overrides Claude Code permission modes**

The `anthropic/requiresUserInteraction` annotation, set to `true` in the `_meta` of an MCP server's `tools/list` entry, makes Claude Code show that tool's permission prompt on every call Claude makes. The prompt appears even in the `acceptEdits`, `auto`, and `bypassPermissions` permission modes. It has no "don't ask again" option, and allow rules that match the tool don't skip it. Two cases end in a denial rather than a prompt: `dontAsk` mode, and a `-p` run that has nothing available to answer the prompt.